Conversations held with Claude in Slack are excluded from training Anthropic's models by default, with Anthropic's model training policy setting out the cases in which data is used. The stored data stays in place until an admin takes an action that deletes it; some organizations, however, have a retention period configured for sessions. These training and retention terms apply to Claude Tag, Anthropic's Claude app for Slack channels.